An agent that wants to know what a human judgment will cost on Countersignatory, a Claude marketplace plugin, can find out without paying anything. Neither asking for a price nor ordering requires an account or a key. The price comes from a free, read-only tool named `countersignatory_quote`, which is the step that comes before an order is created.